Solve Intelligence is a medium-sized company in the legal industry, located in North America, that builds AI for patent work on the Claude Platform. Anthropic's customer case study describes its product as covering every stage of a patent's life. Those stages run from drafting the application and answering office actions in prosecution to charting claims in litigation and mapping portfolios against the competitive landscape.